A threaded discussion, with replies under replies, should come back from Claude structured outputs as a flat array, each comment carrying its parent's ID:

```json
{
  "type": "array",
  "items": {
    "type": "object",
    "properties": {
      "id": { "type": "string" },
      "parent_id": { "type": ["string", "null"] },
      "text": { "type": "string" }
    },
    "required": ["id", "parent_id", "text"],
    "additionalProperties": false
  }
}
```

The nested alternative would be a recursive schema, which structured outputs don't support. That stays true although the API lets a root reference, `"$ref": "#"`, through outside `definitions` and `$defs`. Claude 5.5 and earlier models differ in some rules.